**Reviewing a plugin that an employee built for themselves**

An administrator can inspect what a member keeps in a personal marketplace: the Claude Enterprise Plugins API returns the plugin's details and lets its files be downloaded. Control stays mostly with the member. Sharing, which decides who can use the plugin, and the choice of which version is served are handled only by that member in claude.ai, and API attempts to upload a version or set the served one get `403`. The API can delete the plugin only from a `manual` (upload-based) marketplace. Plugins that behave this way have `owner.type` set to `user`.